A chemistry flashcard generator shares one configuration file across three deployments: the first-party Claude API, Claude Platform on AWS, and Claude Models on Google Cloud (Anthropic managed). The developer wants to set Claude Mythos Preview with US-only processing as the common choice.

That pairing doesn't carry across all three. Data residency, which fixes where inference runs through `inference_geo`, lists Claude Mythos Preview on the first-party Claude API alone, for both the Messages API and Claude Managed Agents. Claude Platform on AWS lists no Claude Mythos model at all. Claude Models on Google Cloud (Anthropic managed) lists Claude Mythos 5.2, 5.1 and 5, but not Claude Mythos Preview.

The developer can keep Claude Mythos Preview for the Claude API deployment only, or pick a model listed for the Messages API on all three platforms, such as Claude Opus 5.6 or Claude Fable 5.2.